**Results row shape and the choice of review format**

The results row shape is the per-case format that an eval runner emits, as `results.jsonl` and `traces/`, in the Claude API skill's build-eval workflow. It also decides how proposed inputs can be reviewed. Cases already in that shape can go straight through the report builder, and the app's owner opens the generated `report.html` to read them. Cases in any other form default to a markdown file. A viewer or notebook that the owner already uses for prompts is preferred over either one.